Devon opened his whole monorepo in Claude and asked to see the storefront running, but the app living in a nested directory was never picked up. In the Code tab of the Claude Desktop app, Claude detects a project's dev server setup automatically and saves the preview configuration in `.claude/launch.json`, placed at the root of the folder selected when the session started. Preview, which shows the running app in the Browser pane, treats that folder as its working directory. Because Devon chose the parent folder, subfolders that have their own dev servers aren't detected automatically. He has two fixes: start a new session directly in the storefront's folder, or stay in the parent folder and add a configuration for that server to `.claude/launch.json` by hand.